Reuse one bucket ID to get Transcripts and Safety Cases into the Amazon S3 bucket that holds a workspace's Sealed Safety Data, provided that bucket can receive them. In the Enterprise Frontier Safeguards beta, the Sealed Safety Data destination looks like this in Python:

```python
"safeguards_storage": {
    "type": "external",
    "external_storage_id": "estrg_01SDCCSbTxrXDpWc1phhtcfK",
},
```

The second field takes type `external` and that identical ID, can ride in the same Claude Admin API request, and falls together with the first if either fails its check. The Claude Console calls it **Safety Case and Transcript storage**; in the API it is `inference_data_privacy.transcripts_storage`.